**`OTEL_LOG_SYSTEM_PROMPTS` and `OTEL_LOG_TOOL_DETAILS` in Claude Code**

`OTEL_LOG_SYSTEM_PROMPTS` was added in Claude Code 2.1.346 (December 11, 2026). It puts custom system prompts and appended system prompts on OpenTelemetry trace spans, in terminal sessions and SDK sessions, and it is off by default. That release also extended the existing `OTEL_LOG_TOOL_DETAILS` option: in addition to what it already did, it began putting the names of the tools offered to the model on OpenTelemetry trace spans.